**Q: I'm creating the Claude for Government app in our identity provider. It wants a return address and an "Identifier". What goes where, and does it change between SAML and OIDC?**

Copy two values from the single sign-on card on the Identity and access page:

- **Redirect URI / ACS URL** is the address your provider sends the user back to after authentication. It is one value for both protocols. OIDC calls it the Redirect URI, and SAML calls it the Assertion Consumer Service URL.
- **SP Entity ID / Audience** is the unique identifier your provider uses to recognize this application. Providers name the field differently, so it may appear as Identifier, Entity ID or Audience URI.

Your "Identifier" field takes the **SP Entity ID / Audience** value.